The HTTP delivery that triggers a self-hosted Claude Managed Agents worker (beta) may end early, by dropping or timing out, and the work item has to survive that. Anthropic's Python sample separates the two lifetimes. The queue-draining coroutine becomes its own task, which is tracked in a set until done, and cancellation is reserved for `shutdown()`:

```python
task = asyncio.create_task(run_queued_work())
inflight.add(task)
task.add_done_callback(inflight.discard)
try:
    await asyncio.shield(task)
except asyncio.CancelledError:
    return {"status": "shutting down"}, 503
```

The call that provides the protection is `asyncio.shield()`.